Picture a platform's Python service that must call `us.anthropic.claude-fable-5-2` for an end customer enrolled in Enterprise Frontier Safeguards (EFS) on Amazon Bedrock. The service holds that customer's project ID and the ID of the user profile linked to it, and both have to be in the request. After installing the newest Anthropic SDK with its Bedrock package, the class to import is `AnthropicBedrock`:

```python
from anthropic import AnthropicBedrock

client = AnthropicBedrock(aws_region="us-east-1")

message = client.messages.create(
    model="us.anthropic.claude-fable-5-2",
    max_tokens=128,
    messages=[{"role": "user", "content": "Hello"}],
    user_profile_id="uprof_011CZkZCu8hGbp5mYRQgUmz9",
    extra_headers={"X-Amzn-Bedrock-ProjectIdentifier": "proj_abc123def456"},
)
```